Keeping auto mode in a `claude -p` or Agent SDK session can require an explicit flag as of Claude Code 2.1.302. When such a session names no permission mode and runs on a third-party provider, has telemetry turned off, or comes from a fresh install, that release makes it begin in `default` mode. The flag that holds the session in auto mode under those conditions is `--permission-mode auto`.